Losing the use of an encryption key affects metadata and content differently in the Compliance API. Listing still shows the metadata of local sessions (sessions run on users' machines), but transcript content is not delivered, and the messages endpoint answers with 503 Service Unavailable for as long as the key is unusable. This behavior concerns organizations on customer-managed encryption keys, which otherwise get local session transcripts normally.